For users in a Zoom sub account, several smaller operations share a classic OAuth scope: uploading or deleting profile pictures and Virtual Background files, getting user permissions and the user summary, listing or deleting schedulers, and adding, listing or deleting assistants. The partner-built Zoom plugin for Claude, in Anthropic's knowledge-work-plugins repository, shows all of these APIs under the scope for viewing and managing a sub account's user information, `user:master`.